**Why pass a copy of the history to the compaction call?**

*I'm new to threads in Python. Also, which argument tells Claude to run the summary in the background?*

No argument does that. Background compaction (beta) is an ordinary `client.beta.messages.create` call that your language's own concurrency tool runs while the conversation continues:

```python
executor = ThreadPoolExecutor(max_workers=1)

sent = len(history)
pending = executor.submit(
    client.beta.messages.create,
    model="claude-opus-5-6",
    max_tokens=16000,
    system=SYSTEM,
    betas=["compact-2026-09-04"],
    messages=history.copy(),
    compaction={"type": "summarize"},
)
```

`executor.submit` hands back a future, so your program moves to the next turn without waiting. Because that turn appends to `history`, the copy keeps the request's list at the messages present when it started. `sent` records their number, which tells you how many to replace from the front once the summary arrives with `stop_reason` `"compaction"`.